Three kinds of connection need authentication when you host the Claude Managed Agents service yourself: a client calling your server, your server calling the model provider, and a worker polling the server for tool work. Each has its own credential and its own holders. Applications and the two CLIs (`ant` and `cma-server-admin`) present the server API key. For model calls, the server presents the inference credential. Polling workers present an environment key. Those are the three credentials of self-hosted Claude Managed Agents.